Life science information spans publications, clinical trials, drugs, genes, regulatory approvals and patents. One listing in the Claude marketplace offers all six of these record types unified and cross-linked behind a single connector that can be added to Claude. Amass, the company behind it, uses the phrase "the biomedical intelligence layer for AI" for this product, which is named the Amass Connector.